# Briefing: Classmethod's Reported Results with Claude Code

**Subject.** Classmethod, a cloud integrator in Japan, turned to AI-driven development with the coding tool Claude Code to overcome chronic shortages of engineering labor. All figures below come from Anthropic's customer story about the company.

| Measure | Reported result |
|---|---|
| Productivity gains | Up to 10x |
| Development time for specific coding tasks | Reduced by up to 90% |
| Time spent reviewing code | Decreased by up to 80% |
| Google Apps Script (GAS) task processing time | Reduced by 96%, from 24 hours to 1 hour |
| Understanding existing codebases | 90% faster |
| Code contributions shipped to production | From 108 merged pull requests in January to 165 in May-June |

**Reading the numbers.** Three of these results are upper bounds, stated as "up to": the 10x productivity gain, the 90% cut in development time and the 80% cut in review time. The development-time figure refers to specific coding tasks. Two results come with before-and-after values, namely GAS processing time and merged pull requests. Anthropic links the rise in merged pull requests to the team delivering features and fixes faster. On GAS, Classmethod commented: "The implementation accuracy is particularly excellent in GAS."

**Scope of use.** Classmethod integrated Claude Code across its coding workflows, from initial implementation to final review. Besides helping developers understand existing code, the tool generated entire logic blocks from detailed designs and created comprehensive test suites.